**Light and Heavy API calls** are the two call types for which the meeting-automation guide of the partner-built Zoom plugin for Claude (anthropics/knowledge-work-plugins) lists per-second Zoom API rate limits. Each limit also depends on the Zoom plan. Light calls are allowed 30 per second on Pro and 80 per second on Business+. Heavy calls have lower ceilings: 10 per second on Pro and 40 per second on Business+.